**A download error on an offline Linux install**

A ship-design firm keeps its Linux workstations on a network that blocks outside downloads, so the administrator deployed Claude from the offline package. A naval architect now sees **Failed to start Claude's workspace**, and the administrator is puzzled by a download-style error on that machine.

Claude Desktop on third-party (3P) uses these messages when the VM workspace bundle or the Claude CLI binary (the agent helper) fails to download or, for the workspace, fails verification. Examples are **Couldn't download Claude's workspace**, **Failed to start Claude's workspace**, **Couldn't download Claude Code**, and **Couldn't install Claude Code**.

On a Linux device with the offline package, the same messages can mean that a file in the package is damaged. The administrator should consider that cause and repair the offline package on the workstation.